Claude Cowork, where a user hands Claude a task to work through, has a starting point on both web and mobile. On the web, the user starts a Cowork session from the home screen at claude.ai. On mobile, the user opens Cowork from the sidebar of the Claude app for iOS and Android. Anthropic announced both on July 7, 2026.